# A Tour of the Reserved `_meta` Keys in MCP

Clients and servers in the Model Context Protocol (MCP) attach additional metadata to their interactions through `_meta`. Some key names are set aside for protocol-level metadata, and an implementation MUST NOT make its own assumptions about the values stored there. Revision 2026-07-28 reserves the following keys.

| Key | Purpose |
| - | - |
| `progressToken` | Opts a request into progress notifications |
| `io.modelcontextprotocol/protocolVersion` | Protocol version for a request |
| `io.modelcontextprotocol/clientCapabilities` | Client capabilities relevant to a request |
| `io.modelcontextprotocol/clientInfo` | Client name and version |
| `io.modelcontextprotocol/logLevel` | Minimum log level for a request |
| `io.modelcontextprotocol/serverInfo` | Server name and version |
| `io.modelcontextprotocol/subscriptionId` | Links a notification to its subscription |
| `traceparent`, `tracestate`, `baggage` | OpenTelemetry trace context propagation |

Of the four `io.modelcontextprotocol/` fields that a client sends per request, two are optional. `clientInfo` has type `Implementation`, and clients SHOULD include it on every request unless they are specifically configured otherwise. `logLevel` has type `LoggingLevel` and tells the server the lowest level it should emit for that request. Logging is deprecated in this revision.

`subscriptionId` travels from server to client. A `subscriptions/listen` request stays open, and its response is a stream of notifications. The server MUST put `io.modelcontextprotocol/subscriptionId` in the `_meta` of each notification delivered on that stream, which lets the client match the notification to the subscription request that started it.

The table does not list every key under MCP's prefix. Official extensions define further keys beneath `io.modelcontextprotocol/`, and third-party extensions define theirs beneath their own vendor prefix. To learn what such a key means, consult the documentation of the extension that specifies it.